**Thinking blocks as a chain**

Thinking blocks sent back to a model with preserved thinking, such as Claude Mythos 5.1, aren't compared as content in the prefix check, which tests the material before each block. Their sequence is checked instead. Every block after the first one sent must have the same previous thinking block that it had when it was produced. Leaving out the oldest blocks, the newest blocks, or all of them is allowed. Leaving out one in between breaks the run and fails the check.